Logs for a fitness-coaching chatbot record only status codes, so nobody can say which conversation lost earlier reasoning or when. The bot runs on Claude Fable 5.1, where preserved thinking checks each replayed `thinking` block against the conversation that produced it. Production telemetry for the Claude API calls should record these items per request:

- The conversation id and turn index.
- The number of thinking blocks replayed in the request.
- Every entry of `input_transformations`, the response array that reports dropped or mismatched blocks.
- The `anthropic-thinking-prefix-mismatch` header if present, since it is unpublished and may change or stop.
- The HTTP status and, on a 400, the error text.
- The request id.

The replay script `drop_block_probe.py` records all of these. Conversation id and turn index matter because breaks are measured per conversation, and the replayed count shows whether a request had any thinking to check.